A podcast tool transcribes long episodes in the background. Its developer wrote handling for pause requests only inside the branch where a transcription is active. He wonders whether the main tool loop needs that handling as well.

It does. With async tools on the Messages API (Claude Opus 4.8 and newer), an application answers a slow call as running and sends the outcome later. The wait tool, of type `wait_20261101`, lets Claude pause for that outcome. Once it's in `tools`, Claude can call it in any response, including when no call is running. The call arrives with a `stop_reason` of `tool_use`:

```json
{ "type": "tool_use", "id": "toolu_02", "name": "wait", "input": { "timeout_seconds": 120 } }
```

The application has to answer such calls, so the handling belongs in the main loop. He must write that loop himself, since the SDK's tool runner doesn't support async tools.